**Custom role got edited. Which activity type, and how do I tell which role?**

The type is `rbac_role_updated`. The Claude Compliance API activity feed, served at `GET /v1/compliance/activities`, records it when an admin updates an RBAC (role-based access control) custom role. Read `role_id` to find out which role it was: that string holds the tagged ID of the updated role. Alongside it are `actor` and the optional `id`, `created_at`, `organization_id` and `organization_uuid`. Permissions being added to or removed from a custom role have their own activity types, `rbac_role_permission_added` and `rbac_role_permission_removed`, so include those in your filter if permission changes are what you're after.